**Who can change fast mode, and where it's available**

Changing fast mode in a Slack channel with Claude Tag takes a full workspace member who is able to message Claude in that channel. Others are told `Only a workspace member who can use Claude here can change fast mode.` and should ask such a member to send the command. Availability is a separate matter. To tell a session problem from a channel-wide one after `Fast mode isn't available for this session.`, retry `@Claude !fast` in a new thread. An identical answer there means fast mode is unavailable in the channel.